**Checks for missing data after a Claude Desktop on 3P copy**

File ownership, the `ant-did` file, and the organization are the three things an administrator checks when a copy of Claude Desktop on third-party (3P) data reaches a new device without some chats, tasks, Code sessions, or projects. The user must own the copied files. The `ant-did` file in the application-data directory must have the same contents as on the old device. For the organization, MDM-managed devices must both set the same `deploymentOrganizationUuid` or both leave it unset, while a device configured through the Enterprise Admin Console must show the old device's organization in its account menu.